The lending skill, part of the "[Retiring] Intuit QuickBooks" plugin in the Claude marketplace, covers QuickBooks Capital small-business financing. Its description names four offerings: QuickBooks Term Loan, Line of Credit, the Intuit Business Credit Card (issued by WebBank) and the QuickBooks Business Loan Marketplace. The connector that carries the skill is retiring and stops working in January 2027.